**Five minutes from "Allow" to tokens**

Five minutes is the window a Zoom app has, starting when the user clicks "Allow", to obtain its access token and refresh token. Missing it sends the user back to authorize again, because the temporary code issued at that click is no longer accepted. The partner-built Zoom plugin's token-lifecycle guide (anthropics/knowledge-work-plugins) identifies that short-lived item as the authorization code and the resulting failure as error 4733 "Invalid authorization code".